EvenUp writes its state-by-state drafting rules and conventions in plain English instead of code, and Claude Sonnet follows them when it writes each section in AI Drafts, EvenUp's drafting product. Emre Yamangil, EvenUp's Principal Machine Learning Engineer, stated the condition for this approach: "That only works if the model obeys the fortieth instruction, buried deep in a long document, as faithfully as the first." His verdict, quoted in Anthropic's case study, was "Claude did."